**(observe mode)** is how the title of the **Claude Approvals** check begins once a policy file in observe mode has been merged. To see it, open another pull request on GitHub, one that is not a draft and that targets the default branch. In observe mode, the Claude Approvals check shows what the policy in `.claude/approvals.yml` would decide and normally counts as passing.